**Q: Our Claude API agent calls tools in a loop, and product just asked us to enable thinking. What should be on my review checklist before I ship?**

Put four items on it, because a tool loop with thinking on has rules for each one:

1. **Blocks to send back.** The rules specify which blocks from Claude's response your code returns to the API on the next request.
2. **Changes during a turn.** What you change while a turn is in progress is subject to rules of its own.
3. **Tool choice.** Tool choice is one of the areas that the rules for thinking with tools address.
4. **Where thinking appears.** The places where thinking shows up in the loop are defined, and your parser has to match them.

Check your loop against Anthropic's thinking-with-tool-use reference on all four points.